**OK, I've created a session in Claude Managed Agents with the Python SDK and now I'm staring at it. How do I actually hand it work and wait for it?**

Open the session's event stream, send the task as a `user.message` event from inside that block, then read events until the session goes idle:

```python
with client.beta.sessions.events.stream(session.id) as stream:
    client.beta.sessions.events.send(
        session.id,
        events=[{"type": "user.message", "content": [{"type": "text", "text": task}]}],
    )
    for event in stream:
        if event.type == "session.status_idle":
            break
```

The variable `task` holds your instruction text, wrapped in a `text` content block. A `session.status_idle` event means that the agent has nothing more to do, which makes it the point to leave the loop. Claude Managed Agents is a beta feature.